Seeing which files exist, looking up one file's metadata and removing a file are all supported by the Claude Files API in the Anthropic Rust SDK. These tasks use the same `client.files()` handle that provides `upload` and `download`, and it works without a beta header. The method names, in the order of the tasks above, are `list`, `retrieve_metadata` and `delete`.